A compliance coordinator at a logistics company has finished updating a policy and wants Claude to draft the statement to the board that the company now meets the rule. She expects the draft right away.

She is using the regulatory-legal plugin from Anthropic's claude-for-legal GitHub repository. Its gap-surfacer skill, which tracks places where policies fall short of regulations, puts a consequential-action gate in front of this request. Before closing a gap as resolved, or producing any output that certifies compliance with a regulatory requirement, the skill tells Claude to read `## Who's using this` in this file and check the user's Role:

```
~/.claude/plugins/config/claude-for-legal/regulatory-legal/CLAUDE.md
```

Four outputs are named as certifications: an internal attestation, a board report, an audit response and a regulator response. Her board report is one of them, so the Role check comes first. A Role of Non-lawyer triggers a question about attorney review.